**A conversation about building a progress bar for outcomes**

Two engineers were sketching a progress display for Claude Managed Agents outcomes, the beta feature (header `managed-agents-2026-04-01`) that has an agent revise its work until a grader passes it against a rubric.

"Which events drive the display?" Priya asked.

"Two families on the same stream," Tomas said. "The `agent.*` events, messages and tool use for example, show the agent working toward the outcome. The grader has three of its own, and only outcome-oriented sessions emit them: `span.outcome_evaluation_start` when it begins on one iteration loop, `span.outcome_evaluation_ongoing` as a heartbeat, and `span.outcome_evaluation_end` when the cycle ends."

"Then I'll print the grader's thinking from the heartbeat."

"You can't, because its reasoning is opaque. Besides its type, the heartbeat has `id`, `outcome_id`, `iteration` and `processed_at`. It tells you the grader is busy, so show a spinner. The text worth displaying is the `explanation` on the end event, something like 'All 12 criteria met: ...'."

"And for the round number I can print `iteration`?"

"Add one if you label it 'Review 1'. All three events count from zero. The first evaluation is `0`, and the one after the first revision is `1`."

Priya wanted to know when the bar should stop. Tomas listed the `result` values on the end event. With `needs_revision`, the agent starts another iteration cycle, so the bar keeps moving. With `satisfied` or `failed`, the session transitions to `idle`. "`max_iterations_reached` also ends in `idle`," he added, "but one final acknowledgment turn comes first. Expect that turn, and don't wait for another evaluation, since none runs."